**`PromptEvaluator`**

`PromptEvaluator` is the Python class that wraps the evaluation pipeline in Claude Academy's "Claude with Amazon Bedrock" course. It handles dataset generation and model grading, and it supports concurrency to make evaluation faster:

```python
evaluator = PromptEvaluator(max_concurrent_tasks=5)
```

Although this example passes 5, the course advises starting with a low concurrency value, such as 3, to avoid rate limit errors. You can then adjust the value based on your API quota.